The project knowledge base is the area on the right side of a classic Claude project's main page. Clicking its "+" button lets a user upload documents, text files or code snippets, which Claude processes and uses as context in all chats within that project. Chats in a project do not otherwise share context with each other: information carries across them only when it has been added to the project knowledge base.